**Tool search: where does it run, and what are its ZDR and HIPAA statuses?**

*I'm comparing Claude API server tools side by side. I pencilled in "eligible" for both columns, guessing they always match.*

The two columns differ here. The tool search tool is eligible for zero data retention (ZDR), with restrictions that apply to Covered Models, and it is not eligible for HIPAA.

As for where it runs, tool search is a server-side tool operated by Anthropic. You send tool definitions in a `/v1/messages` request, Anthropic searches them in memory for that call, and nothing is stored once the response is returned. Your comparison should read: server-side, ZDR eligible with Covered Models restrictions, HIPAA not eligible.